A shell `export` does not survive a reboot, whereas a `.env` file does, and Docker Compose auto-loads it. An Anthropic MCP tunnel deployment can therefore store `TUNNEL_DOMAIN` and `TUNNEL_TOKEN` in such a file, protected with `chmod 600`. To prevent secrets from being committed, a `.gitignore` lists `.env` and `data/`; the latter directory, created beside `config`, contains the sensitive keys `tls.key` and `ca.key`. This layout is produced by the `/create-docker-mcp-tunnel` command of the mcp-tunnels plugin.